**Q: What formulas does Anthropic's performance-report skill use for paid ads?**

The skill belongs to the marketing plugin in the knowledge-work-plugins repository, and its paid advertising metrics apply to both search and social ads. Click-through rate (CTR) is clicks / impressions. Cost per click (CPC) is total spend / clicks, and cost per mille (CPM) is the cost per 1,000 impressions. Conversion rate is conversions / clicks, so it is measured against people who clicked, not everyone who saw the ad. Cost per acquisition (CPA) is total spend / conversions. Return on ad spend (ROAS) is revenue / ad spend.